**Q: We get submissions with bad codes all the time, sometimes on the procedure side and sometimes on the diagnosis side. How would Anthropic's Prior Authorization Review Skill treat those?**

Under Lenient Mode, the default policy in the skill's `references/rubric.md` (anthropics/healthcare repository), both kinds of problem produce a PENDING recommendation rather than a denial. What gets requested differs slightly. For invalid CPT/HCPCS codes, the rubric's decision table calls for requesting code clarification or a corrected submission. For invalid ICD-10 codes, it calls for requesting diagnosis code clarification. Code validation is the second of the rubric's three steps, after provider verification, and any invalid code of either type is enough to pend the request.